**Archive** is the claude.ai action that permanently retires an MCP tunnel in Claude Enterprise and disconnects the tunnel's clusters and hosts. An Owner or Primary Owner opens the tunnel's page from **Organization settings > Tunnels** (https://claude.ai/admin-settings/tunnels) and selects **Archive** in the three-dot menu at the top of the page. It belongs to the third removal step, after the tunnel stack is stopped.